Setting `ANTHROPIC_WORK_SECRET` is your responsibility in self-hosted Claude Managed Agents (beta). The variable holds the work item's secret for its session. Unlike `ANTHROPIC_SESSION_ID` and `ANTHROPIC_WORK_ID`, which `ant beta:worker poll` sets for an `--on-work` script, this one is not set by the poller. You supply it yourself by forwarding the secret of the claimed work item.